An alert rule at a ski resort pages someone whenever a log mentions a failed handshake. It fired once overnight for the link between Claude and the lift schedule tool, which works fine this morning.

That link is an MCP tunnel in Claude Enterprise, and the line is `tls handshake failed` in the log of the tunnel's proxy. One such line during a reconnect is expected. The pattern that matters is a repeat for each request, which means that Anthropic rejects the proxy's certificate. Four causes then need checking:

- The certificate authority (CA) isn't active on the tunnel.
- The route name contains an underscore.
- The server certificate expired.
- The resort's own certificate misses a requirement.

The engineer changes the alert to watch for repetition. Research preview tunnels are covered only on release 3.0.0 or later.